`{PARTIALS}` is a placeholder in the DRAFT BRIEF of the math-proof `siege` skill. It is empty in the SHORT tail (the tail being the steps after the rounds) and whenever the final round R is below ESC_ROUND. In the FULL tail with R ≥ ESC_ROUND, because the newest [GOAL] line is uncertified, it makes `proof.md` write out with full proofs every PROVED result that settles a natural special case, exactly reformulates or reduces the goal (stated as a theorem), or identifies the goal or its open core with a named known statement. The most general come first, ahead of what remains open.